**Office hours at Code w/ Claude 2026 Tokyo needed booking ahead, but demos didn't. Correct?**

Correct. According to the Code w/ Claude 2026 Tokyo agenda, demos and office hours both ran all day, but attendees got into them in different ways. A demo was a drop-in activity: the agenda invited people to stop by for one between sessions. Office hours worked by reservation, and attendees were told to sign up in advance. The event's language note also stated that office hours were held in English.